Two engineers on a library's book-recommendation kiosk disagree. One wants a background program to drop the Idira identity token somewhere the app can pick it up. The other wants the app to ask for the token itself.

Workload Identity Federation for the Claude API supports both with Idira Secure Workload Access (SWA). The token is a JWT-SVID, a short-lived JWT carrying the workload's SPIFFE ID, and the Anthropic SDK can get it in two ways:

- **File:** spiffe-helper keeps a current JWT-SVID in a file, and the SDK reads it.
- **Token provider:** the app passes the SDK a function that fetches the JWT-SVID from the SWA Agent. This needs a third-party SPIFFE library and isn't available in every language.

The file route carries a warning. Any process that can read the file can call the Claude API as the kiosk, so only the kiosk's workload may have read access.